Where can a worker that you run yourself claim agent sessions, and for which models? It can do so on the Claude API and on Claude Platform on AWS, for all models, with beta as the status in both places. Choosing one platform over the other therefore does not narrow the model coverage or change the release stage. On either one, self-hosted workers are delivered through the Managed Agents API.